Each animal at a pet shelter network needs a short adoption profile, and a Go developer is looping over the records to send them to Claude together. The unclear part is where the animal's ID goes and where the prompt goes.

For the Message Batches API, the Go SDK nests three types. The outer `anthropic.MessageBatchNewParams` has `Requests`. That slice holds one `anthropic.MessageBatchNewParamsRequest` per animal. Each of those carries a `CustomID` string, which labels the request, and `Params`, an `anthropic.MessageBatchNewParamsRequestParams` with the model and messages.

```go
params := anthropic.MessageBatchNewParams{
    Requests: []anthropic.MessageBatchNewParamsRequest{
        {
            CustomID: "dog-417",
            Params: anthropic.MessageBatchNewParamsRequestParams{
                Model:     "claude-opus-5-6",
                MaxTokens: 16000,
                Messages: []anthropic.MessageParam{
                    anthropic.NewUserMessage(anthropic.NewTextBlock("Write an adoption profile for a calm senior beagle")),
                },
            },
        },
    },
}
batch, err := client.Messages.Batches.New(ctx, params)
```

Results arrive in any order, so `CustomID` is what ties a profile back to its animal.